`client.Messages.New` sends a message request to the Claude API in the Anthropic Go SDK. It takes a context and an `anthropic.MessageNewParams` value holding `Model`, `MaxTokens` and `Messages`, and it returns a response and an error. The error is checked before the response is used.

```go
client := anthropic.NewClient()

response, err := client.Messages.New(context.Background(), anthropic.MessageNewParams{
    Model:     "claude-opus-5-6",
    MaxTokens: 16000,
    Messages: []anthropic.MessageParam{
        anthropic.NewUserMessage(anthropic.NewTextBlock("What is the capital of France?")),
    },
})
if err != nil {
    log.Fatal(err)
}
```